Look over the page of an existing MCP tunnel in claude.ai before you start tracking its Claude Enterprise expiry dates. Is the **Connect tokens** section missing? Does the page display **Beta token** or a **Beta** badge? A yes to any of these means that the upgrade guidance should be read first, unless a credential has leaked, which outranks it. A tunnel showing one of these signs is a research preview tunnel.